The IT support desk at an engineering firm takes questions from staff who use many different Autodesk programs. Its manager wants an AI assistant to answer them from the vendor's own manuals and not from memory, and he doubts that one connection could cover so many programs.

The Autodesk Product Help plugin on the Claude marketplace addresses both concerns. According to its marketplace listing, the Autodesk Product Help MCP Server connects AI agents directly to Autodesk's official product documentation. The listing says this direct connection enables accurate, real-time answers across 110+ products. For the manager, that means a single server is presented as covering more than a hundred and ten Autodesk products, with the official documentation as the place the answers come from. The accuracy and coverage claims are the listing's own.